**Where chat, recording, captions and streaming live in the Zoom Video SDK for Web**

Chat, command messages, cloud recording, live transcription, live streaming and subsessions each have a dedicated object in a Zoom Video SDK web app. Those jobs map, in order, to `ChatClient`, `CommandChannel`, `RecordingClient`, `LiveTranscriptionClient`, `LiveStreamClient` and `SubsessionClient`. The Zoom plugin's web API reference in anthropics/knowledge-work-plugins groups the six as "Level 2: Feature Clients". An array of `Subsession` comes back from only one listed method, and the rest give `ExecutedResult`.

```
SubsessionClient.getSubsessionList()   → Subsession[]
all other listed feature-client methods → ExecutedResult
```